**User ID** on a Keycloak user's **Identity provider links** tab takes the `sub` of the grant from a self-hosted Claude Managed Agents deployment, while **Username** takes the agent ID. The `sub` starts with the deployment's issuer URL, its `https` changed to `wimse`, and continues with `/issuers/default/agent/` and the agent ID. A tenant ID, when the operator provides one for the agent, is written where `default` stands.